**What is this Compliance API error telling me?**

```json
{
  "error": {
    "type": "permission_error",
    "message": "Missing required scopes. Got: ['read:compliance_activities'] Needed one of: ['read:compliance_user_data', 'read:org_audit']"
  }
}
```

This is the 403 that Claude's Compliance API returns when a call goes beyond the key's scopes, meaning its granted permissions. The `Got` list is what your key carries, here only `read:compliance_activities`. The `Needed one of` list is what the endpoint accepts, so either `read:compliance_user_data` or `read:org_audit` would satisfy it. On the delete endpoints the wording is `Needed: [...]` instead, which matters if you parse the message. A Compliance Access Key's scopes can't be edited, so create a new key with the scope you need.